"Long-Range Risks" is the part of a protocol's Known Potential Risks subsection where the clinical-trial-protocol skill, in Anthropic's anthropics/healthcare repository, has Claude list 3-5 potential long-term risks. For drugs the skill names chronic toxicities (cumulative organ damage), immunosuppression, secondary malignancies and reproductive risks. For devices it names chronic foreign body reaction, late device failure and long-term tissue changes. Claude is also told to acknowledge unknown risks when the intervention is novel.